For a language-tutoring app, a Java developer wants to save each complete Claude reply to the lesson history once streaming finishes. He is unsure where in the stream pipeline the collecting should happen and when the result is ready.

The Claude Java SDK handles this with `MessageAccumulator`, a helper that assembles the final message from streaming events, in three steps. Create it with `MessageAccumulator.create()`, feed it every event with `.peek(accumulator::accumulate)`, and call `accumulator.message()` after the stream has been consumed.

```java
MessageAccumulator accumulator = MessageAccumulator.create();
try (StreamResponse<RawMessageStreamEvent> streamResponse = client.messages().createStreaming(params)) {
    streamResponse.stream()
        .peek(accumulator::accumulate)
        .flatMap(event -> event.contentBlockDelta().stream())
        .flatMap(deltaEvent -> deltaEvent.delta().text().stream())
        .forEach(textDelta -> System.out.print(textDelta.text()));
}
Message message = accumulator.message();
```

The `message` variable holds the content, tool calls, stop reason and usage for the lesson history. Streams from `client.beta().messages()` use `BetaMessageAccumulator` instead.